A game studio's tools engineer, Dmitri, has a chat bot that forwards every message it receives into his Claude Code session. Forty people can message it, and it never checks who is writing. He wants it to carry tool approval prompts too, so he can answer them over lunch.

The bot is a Claude Code channel (an MCP server that pushes events into a session, in research preview; Team and Enterprise organizations must enable channels). The feature he wants is permission relay, which a server opts in to by declaring `claude/channel/permission`. He shouldn't declare it yet. Anyone who can reply through the channel can approve or deny tool use in his session, including `Bash`, `Write` and `Edit` calls. The capability belongs only on a channel that authenticates the sender, for example with an allowlist check at the top of the TypeScript inbound handler:

```ts
if (!allowed.has(message.from.id)) return
```